Sample interactions in a Claude customer support prompt are example customer and assistant exchanges that should be representative of the ideal customer interaction. They can contain more than simple questions and answers: guardrails (dos and don'ts for the assistant) and tool calls can appear in them too. In Anthropic's Acme Insurance example for the Claude API, one sample declines a product the company does not sell, and another prepares to use a quoting tool.